**Lab: Refusing a Tool Call From the Loop in Ruby**

In this exercise, a Ruby agent on the Claude Messages API has a `send_email` tool, and you want to block some calls before they execute. The manual agentic loop is the recommended design for approval flows. This lab covers the alternative for an agent already built on the SDK tool runner (beta), which runs the tool loop automatically.

**Step 1: find the opening.** Each iteration of the runner yields the assistant message before the requested tools run. In Ruby you receive those messages inside `each_message`.

**Step 2: inspect.** Look at the tool call in the yielded message and decide whether the email should go out.

**Step 3: take over.** A take-over means that you send the assistant message and the tool results yourself. Build `tool_results` with a `tool_result` for every call in the message, then run this inside `each_message`:

```ruby
runner.feed_messages(
  { role: "assistant", content: message.content },
  { role: "user", content: tool_results }
)
```

In Ruby this stops the function from running.

**Step 4: limit the turns.** Any take-over should have a turn limit. Ruby's `max_iterations` doesn't count these turns, so keep your own counter.

**Discussion: would this port?** Only to some languages. TypeScript, Java, and PHP have take-overs that can stop the function, and TypeScript and PHP require a `tool_result` for every call. After a take-over in Python or C#, the function runs anyway and the email would be sent. Go has no take-over. For those three SDKs, place the check in the tool function and return a "user declined" result.